**Q: I currently split `mcp__` tool names by hand to work out which MCP server a permission request belongs to. Is there a cleaner way in the TypeScript Agent SDK?**

Yes, on Agent SDK v0.3.274 or later. For an `mcp__*` tool, the `canUseTool` permission callback in the Claude Agent SDK for TypeScript receives an `mcpServer` option shaped `{ name: string; source: string }`. It identifies the MCP server that serves the tool and where that server's definition came from, with the fields of `McpServerProvenance`.

```typescript
// Inside canUseTool
if (options.mcpServer) {
  console.log(options.mcpServer.name, options.mcpServer.source);
}
```

The option is absent for tools that aren't `mcp__*` tools, so check for it before reading its fields.